**Getting a 403 when disabling an API key. Where do I see the specific reason?**

My handler only looks at the HTTP status right now, and I'd like to branch on something more precise.

Read `error.details.error_code` in the response body. The Claude API's beta Disable API Key endpoint (`POST /v1/organizations/api_keys/{api_key_id}/disable`) has two error codes listed for it: `api_key_requester_unconfirmed` and `sandbox_egress_restricted`. Both come with HTTP status 403, so the status alone can't tell them apart. Like any method in the Claude API, this endpoint can also return the general HTTP errors, so keep a fallback branch for failures that match neither of those two codes.